**Q: I'm new to running the Claude apps gateway and haven't listed any Opus model in `gateway.yaml`. What will my developers start on?**

It depends on whether the gateway still offers an Opus. If your `models` block lists no Opus but `auto_include_builtin_models` is on, developers can move to newer versions as you upgrade the gateway. Opus 5.6 and Sonnet 5.6 are the exceptions: upgrading alone doesn't offer them, and you have to list each one explicitly in the `models` block by its built-in ID, with Claude Code v2.1.354 or later on the gateway server.

When the Claude apps gateway offers no Opus at all, developers start on Sonnet. Keep in mind that a default model, a policy, or an upstream's own `models` list can also change the model they get.